**Our lab wants to start building with Claude, but I assumed we have to get accepted into Anthropic's science program before we can touch the API. Is that right?**

No. Acceptance into the AI for Science Program, which awards free API credits to researchers, is not a condition of API access. Create a Claude Console account and you can reach the Claude model family through the API immediately, without contacting Anthropic first. What the program adds is free credits for approved projects. Your lab can therefore open a Console account today, buy API credits if you need them, and submit an AI for Science application separately.